**The `update-user-attrs` and `bootstrap` commands**

`/claude-for-msft-365-install:update-user-attrs` and `/claude-for-msft-365-install:bootstrap` handle per-user setup of Claude for M365, the Claude add-ins for Office, on third-party platform deployments. Both belong to the `claude-for-msft-365-install` plugin. The `update-user-attrs` command writes per-user connection values via Microsoft Graph extension attributes. The `bootstrap` command builds a bootstrap endpoint for per-user MCP servers, skills and dynamic config.